**Success status, same model family, missing reasoning**

Sharing the Sonnet name does not make two models able to read each other's thinking. A request can return 200 in `"error"` mode and in `"drop_block"` mode of `prefix_mismatch_behavior` while the Claude Sonnet 5.5 thinking blocks in its history are dropped as `model_binding_mismatch`, the reason used when the answering model cannot read them. That happens when Claude Sonnet 5 ends up handling the call. The client need not have picked the older model itself: one route to this downgrade is a server-side fallback.